**Q: Which model does the "Ship Your First Managed Agent" workshop use, and can I swap it if our room keeps hitting the rate limit?**

Every agent in Anthropic's workshop runs on `claude-opus-5-5`. Each agent has its own model, though, so the incident commander (the coordinating agent) and the investigators (one per open alert) can be changed separately in `.env`. The variables are `SRE_COMMANDER_MODEL` and `SRE_INVESTIGATOR_MODEL`. To change only the investigators:

```
SRE_INVESTIGATOR_MODEL=claude-haiku-5-5
```

According to the workshop's README, `claude-haiku-5-5` investigators are faster and cheaper, which helps when a room shares one API key's rate limit.